Claude Code, when its sessions run through Microsoft Foundry, is no place for protected health information (PHI). HIPAA readiness, the arrangement Anthropic provides for organizations handling PHI, does not extend to Claude Code through Foundry. The exclusion stands even though Claude in Microsoft Foundry is otherwise an eligible service for HIPAA readiness once its agreements and subscription configuration are in place.